A team building a lightweight book club app wants meetings to appear inside the app, but the native Zoom library adds more weight than they can accept. They already operate a website.

When SDK size is prohibitive, the Zoom plugin's SDK Size Optimization guide (Anthropic's `knowledge-work-plugins` repository) suggests loading the Zoom Web SDK in a native WebView, a view that shows a web page inside the app. The WebView points at a meeting page that the team hosts.

```swift
// iOS
let webView = WKWebView(frame: view.bounds)
webView.load(URLRequest(url: URL(string: "https://your-app.com/zoom-meeting")!))
```

```kotlin
// Android
webView.loadUrl("https://your-app.com/zoom-meeting")
```

Because the native SDK is not used, this approach has no native SDK size impact. The guide lists two costs: access to native features is reduced, and the team must handle WebView setup and web hosting.